**Briefing: what a breakdown diagnosis delivers, and where it goes**

*Subject: outputs of the breakdown-diagnosis skill in Anthropic's Claude for Manufacturing plugin*

**Deliverables.** The skill lists eight outputs:
- ranked candidate causes, each with evidence, what to check first, expected fix and repair path
- cited history, meaning the prior work orders and close-out notes behind each candidate
- a sensor observation summary, given even when the data showed nothing
- a figures block holding counts and absences with their queries
- a preventive maintenance (PM) plan adjustment proposal
- a downtime record
- a bad actor ranking of assets, in batch mode
- the maintenance section of the Operations command-center page, an artifact that the user places

**Delivery.** Claude is told to print every document in full in the reply, because a document that exists only on disk has been neither seen nor checked. An extra copy as Word or Excel is fine, `.txt` is not, and a file may never replace the reply. A record passed to another skill is saved and summarised instead of pasted as raw YAML. The name on an approval is asked for and never taken from the account.

**Handoff.** The downtime record follows the contract `shared/contracts/downtime-record.md` and has exactly the shape that the `daily-production-report` skill consumes, with no transformation between them. An outage still in progress has a null duration, not zero, and the `safety_flagged` field travels with the record. Folding the diagnosis into the next report's downtime log is done on the `daily-production-report` side.

**Status.** Until a technician confirms it, the diagnosis is advisory. The record carries that state so that the report cannot show an unconfirmed cause as established. The PM proposal goes as a draft to the planner, who owns the schedule.